# Design note: memory in Stage 3 of the Agent SDK workshop

**Scope.** Anthropic's Agent SDK workshop teaches the Claude Agent SDK's Python API in a four-stage guided demo. Stage 3 introduces memory through the `ENABLE_MEMORY` setting.

**What already works.** Within-session memory, where a follow-up question is understood in context, is present at every stage with no toggle. `ClaudeSDKClient` preserves the conversation history for as long as it is connected.

**What has to be added.** Cross-session memory means closing the terminal, running the agent again tomorrow and finding that it still knows your preferences. That requires a persistence layer, and it is the part that `ENABLE_MEMORY` unlocks.

**Available mechanisms.** The SDK has two extension points with different triggers.

- A *tool* appears in the model's tool list, and the model decides mid-turn whether to call it. Tools supply capabilities that the agent needs.
- A *hook* is a callback that the SDK fires on a lifecycle event, such as a user submitting a prompt or a tool being about to run. The model cannot see it. Hooks suit guardrails, context injection, logging and blocking. `PreToolUse`, `PostToolUse` and `UserPromptSubmit` are lifecycle hooks, and they fire automatically, sparing you the manual interception that the raw Messages API would require.

**Design.** Stage 3 uses one of each. Saving is handled by a tool, which leaves the choice of what to keep with the model. Recall is handled by a hook, which injects the saved memories into every new conversation automatically. Because the SDK triggers the hook, loading memories does not depend on the model choosing to ask for them.